Freelance contributors send edits to a board-game publisher's rules repository, and several of them can commit directly. The publisher's agent formats those rules, and the operator wonders whether a freelancer could steer it without ever touching the agent's setup.

On a self-hosted Claude Managed Agents server, a freelancer could. An agent can follow skills kept in the `.claude/skills` directory of its session's repositories, so whoever can commit to that directory can instruct the agent.

The setting `git.repository_skills` (`CMA_GIT__REPOSITORY_SKILLS`) decides whether the server tells the agent to look for skills there, and it defaults to `true`. Switching it to `false` removes the pointer but not the risk: an agent that lists the repository's files can still come across a skill and follow it. The publisher therefore has to treat commit access to `.claude/skills` as the boundary, whichever value the setting has.